A mobile developer is starting her first large Claude Code project and has pasted the install steps and a project summary into the instructions file. She asks a colleague whether that is enough. Michael Carpenter of Twilio, who built the Feature Factory development system with Claude Code, would say it is the wrong kind of document. He advises treating CLAUDE.md, the file that loads into context every session, as the project's constitution, not a README. His instruction is to write it as if onboarding a brilliant colleague who forgets everything between sessions. The reason he gives is blunt: "Every instruction that isn't in CLAUDE.md is an instruction that will be forgotten tomorrow." For the developer, that means writing down the rules and expectations she would otherwise explain aloud, in addition to the summary she already has.